One domain of a Claude Tag bundle is found at `/v1/organizations/claude_tag/bundles/{bundle_id}/domains/{domain_id}`. GET retrieves it, POST updates it and DELETE removes it. Retrieval and update both result in `*anthropic.BetaClaudeTagBundleDomain`, while removal results in the distinct type `*anthropic.BetaClaudeTagDeletedBundleDomain`. Users of the Anthropic Go SDK pass a `domainID` string and a params struct to the matching beta method, `Get`, `Update` or `Delete`, on `client.Beta.Organization.ClaudeTag.Bundles.Domains`.

```go
domain, err := client.Beta.Organization.ClaudeTag.Bundles.Domains.Get(ctx, domainID, getParams)
domain, err = client.Beta.Organization.ClaudeTag.Bundles.Domains.Update(ctx, domainID, updateParams)
gone, err := client.Beta.Organization.ClaudeTag.Bundles.Domains.Delete(ctx, domainID, deleteParams)
```